**Q: I want my Claude Code slash command to run git, but I'm uneasy about handing it the whole shell. Can I narrow that down?**

You can, with a command filter on Bash in the `allowed-tools` frontmatter field, which sets the tools a command may use. The frontmatter reference in Anthropic's plugin-dev plugin shows these patterns, each as a separate example:

```yaml
allowed-tools: Bash(git:*)           # Only git commands
allowed-tools: Bash(npm:*)           # Only npm commands
allowed-tools: Bash(docker:*)        # Only docker commands
```

Filters can go narrower than a whole program and name particular subcommands:

```yaml
allowed-tools: Bash(git status:*), Bash(git diff:*)
```

At the opposite end, `allowed-tools: "*"` allows all tools, and the reference marks that value as not recommended. For your case, `Bash(git:*)` or the narrower pair fits.